**The process defines the blast radius**

In a self-hosted sandbox for Claude Managed Agents (beta), a tool has exactly the power of the process that runs it. Anthropic neither inspects nor verifies the sandbox image, so the limits on that process come from you. "Blast radius" is the damage that a compromised tool execution could do, and it has three dimensions.

The first is privilege. Give the process user the least it needs, run it as non-root, drop Linux capabilities that serve no purpose, and make the root filesystem read-only.

The second is network reach. VPC and firewall rules decide what the sandbox can contact. With no egress limits, a hijacked tool execution can connect to any external host, so allow only the endpoints that your tools require.

The third is the filesystem, where the rule is to mount only the directories the tools use.

Memory stores show why process permissions matter. A store attached with `read_only` access is safe from uploads, yet its working copy under `/mnt/memory/` in the sandbox can still be changed. The agent's `bash` commands can alter it. So can custom tools and MCP servers served from the sandbox, because they inherit the permissions of the worker, the process serving the session.

Such a change lasts. The worker makes no attempt to restore the file, and subsequent tool calls read the modified content while it serves the session. Only a new version of that file in the store, arriving during that time, causes the next sync to replace the local copy. To rule out these edits, disable `bash` for the agent and withhold any custom tool or MCP server that writes to the sandbox's filesystem.